**Which Claude Science data a customer-managed key reaches**

A file that sits in a researcher's project and is never sent to Claude stays on that researcher's computer. The same holds for artifacts, memory, and conversation history, none of which Anthropic hosts. Just the portion sent to Claude arrives at Anthropic, and there a customer-managed encryption key (CMEK) covers it if the organization uses one. This is how the Claude Science desktop app divides its storage. Standalone access ended December 16, 2026, and January 8, 2027 for Enterprise.